`worker.id`, when placed in the roster of a Claude Managed Agents (beta) coordinator, acts purely as a reference to an agent that was created separately. The worker does not take on the coordinator's configuration: it runs with the `model`, `system` and `tools` of its own definition. Billing follows the same rule, so the worker's tokens are charged at the rates of the worker's model and not the coordinator's. In the Python SDK the reference appears inside the `multiagent` block:

```python
"subagents": {"type": "enabled", "predefined_agents": [worker.id, {"type": "self"}]}
```